Around 13:00–13:30 UTC, the previous day's Claude Enterprise engagement numbers typically become available. Take June 5 as an example: at 06:00 UTC the latest day on offer is usually June 3, two days back, and by 15:00 UTC June 4 has typically arrived. This timing belongs to the engagement and adoption endpoints of the Claude Enterprise Analytics API, which answer each request with a snapshot of the requested day for user activity, summaries, projects, skills, or connectors. A late upstream data pipeline can delay that arrival.